**`hooks module not loaded` in a `claude -p` run**

A `claude -p` run may print `hooks module not loaded` in a line that starts with a mod's name. The message means Claude Code refused that mod's hooks module. It is sent to stderr, because `claude -p` is non-interactive and such a run has no transcript. The text following `not loaded:` gives the refusal reason, which is the part to look up among Claude Code's refusal messages.